Lowering the effort level does not make Claude Sonnet 5.6, Claude Opus 5.5 or Claude Opus 5.6 accept a request to switch thinking off. These three models always think, and the Claude API responds with a 400 to such a request whatever the effort. Supplying a thinking budget fails with the same status. C# code using the Anthropic SDK should leave `Thinking` out or send the equivalent `ThinkingConfigAdaptive`; the class to avoid on these models is `ThinkingConfigDisabled`.